A junior analyst named Tomás opens an HTML file that Claude made for exploring a database query. He sees controls, a panel that changes, and a block of text at the bottom, and he wonders how the parts fit together.

The file is a playground, as defined by the playground skill in Anthropic's claude-plugins-official repository. A playground is one self-contained HTML file with a fixed arrangement. Interactive controls sit on one side, a live preview sits on the other, and a prompt output with a copy button sits at the bottom. The arrangement matches the order of use. Tomás adjusts the controls and explores visually by watching the preview. When the preview shows what he wants, he presses the copy button and pastes the generated prompt back into Claude.